After several lecture-style sessions on AI, a research director notices that attendance is fine but his teams show little excitement and rarely try anything new. He wants a format that gets people experimenting.

Anthropic's Enterprise AI Transformation Guide for Life Sciences tells organizations not to overlook experiential learning, which is learning by doing, and its example is the hackathon. The guide argues that hackathons bring energy and experimentation that top-down training never achieves. It explains the effect this way: "When teams compete to solve real problems with AI, learning happens organically and enthusiasm builds."

That sentence gives the director his design. He forms teams, gives them real problems from their own work instead of invented exercises, and has them compete to solve those problems with AI.